Adding the session creator's email to a commit trailer doesn't require parsing a token in a Claude Code self-hosted environment (Team and Enterprise public beta), because the runner hands wrapper scripts a pre-extracted copy of the `act.email` claim. No signature check backs that copy, so a wrapper that issues credentials based on the email should verify the session token and take the claim from there. The address is personally identifiable information, and it is absent whenever the token lacks a creator email, as with sessions made by the organization's service identity. The variable is `CCR_SESSION_ACCOUNT_EMAIL`.